**Q: I cloned the voice from my first Seedance clip, ran text-to-speech for the others and lipsynced them. The final video is way shorter than I planned. What happened?**

You ran the pipeline that the QuickDesign skill's voice-continuity reference warns against. Its typical bad run generates segment 1 natively with Seedance 2.0 R2V (reference-to-video), which is correct. It then extracts the audio, clones the voice, runs TTS for segments 2 and 3, generates two silent Seedance R2V clips, lipsyncs both and concatenates. According to the reference, lengths drift because lipsync's `sync_mode=cut_off` truncates the silent video to the length of the TTS audio. Its example ends at 35s instead of a 45s target. The recommended route passes segment 1's audio to later segments with `--reference-audio`.